Passing an invalid JWT token in the header of a Zoom OAuth request produces a failure whose text, "Exception error message.", does not describe the cause. A developer who sees it should confirm the JWT's signing is correct and that the header carries a valid token, according to the Zoom plugin's `oauth-errors.md` reference. Zoom identifies this case with error code 4724.